# The upgrade sequence for MCP tunnels in Claude Enterprise

The normal upgrade moves an MCP tunnel to a new release. It applies to a tunnel on release 3.0.0 or later, which can be recognized on its page in claude.ai by a **Connect tokens** section with neither a **Beta** badge nor a **Beta token**. It also applies to release 3.0.0 or later that was upgraded from alpha.

The procedure has five stages, and it is repeated for every install of the tunnel stack:

1. Verify the release.
2. Rebuild any images that you built yourself.
3. Prepare the new release.
4. Apply the change.
5. Test the tunnel with a tool call.

Files stay untouched until stage 1 succeeds. Verification is a separate job because deployment tools skip it. Anthropic's release workflow signs three artifacts: the Helm chart, the `tunnel-gateway` image (the proxy) and the `tunnel-client` image. Helm, Argo CD and Docker ignore those signatures, so an operator checks them before every install or upgrade.

Stage 2 matters to teams that added a forward proxy's certificate authority (CA) to the images. Those images are rebuilt on top of the new release, and the resulting digests are pinned.

Unless a step states otherwise, some conventions hold throughout. Helm commands use `values.yaml` and the name `mcp-tunnel`. An install with another name uses that name in place of `mcp-tunnel` in all steps and commands. Docker Compose commands run in the install's deployment directory. Installs managed by Argo CD or `kubectl apply`, Kustomize included, use the Helm instructions wherever their tool has no instructions of its own.